**Q: The scope picker for my new Enterprise Admin API key won't let me add `read:analytics`. I own this organization. Is it a bug?**

That behavior follows from your role. Scopes are the permissions that an Enterprise Admin API key holds, and two owner roles have different rights over them. The primary owner can choose any scope at all. An organization owner is limited to the Compliance API scopes (`read:compliance_activities`, `read:compliance_user_data`, `delete:compliance_user_data`, and `read:compliance_org_data`), and even those only on a key for their own organization. Because `read:analytics` belongs to the analytics APIs, it falls outside what an organization owner can select. Take the request to your primary owner, as you would for any scope outside the Compliance API.